# Who May Send a Cancellation in the Model Context Protocol

The Model Context Protocol (MCP) specification, version 2026-07-28, includes an optional mechanism for cancelling requests that are still in progress. It relies on notification messages, which are "fire and forget." A client that wants one of its earlier requests terminated SHOULD say so with a cancellation notification.

The message is a JSON-RPC notification whose method is `notifications/cancelled`:

```json
{
  "jsonrpc": "2.0",
  "method": "notifications/cancelled",
  "params": {
    "requestId": "123",
    "reason": "User requested cancellation"
  }
}
```

Inside `params`, `requestId` names the request to cancel. The `reason` string is optional and exists so that it can be logged or displayed.

Clients and servers follow different rules about when this method may be used. A client's notification MUST point only at a request that the client issued earlier and that is believed to still be in progress. An ID the client never sent, or a request it knows has finished, is not a valid target. On the Streamable HTTP transport the client does not need the message at all, because closing the SSE response stream is the cancellation signal there.

A server has one permitted use, and it is mandatory. When the server tears down a subscription stream, it MUST send `notifications/cancelled` referencing the ID of the `subscriptions/listen` request for that stream. Every other use is forbidden: servers MUST NOT send `notifications/cancelled` for any other purpose. A cancellation traveling from server to client therefore always means that a subscription stream is being terminated.